**Q: Both subagents and dynamic workflows put several agents to work in Claude Managed Agents. What really separates them?**

The answer is who is steering. When an agent uses subagents, it delegates each task itself, reads what each subagent reports, and determines what happens next. The agent stays in the loop between steps.

A dynamic workflow moves that role into code. Claude writes a program, and the program orchestrates the agents without Claude's direct involvement. Context and results travel from one agent to another programmatically, and the program combines the results.

Both methods belong to multiagent orchestration, a beta feature. An agent can use them together under the `multiagent_20261001` type, which Amazon Bedrock does not offer.